Getting the MCP tunnel stack running on Kubernetes as a single Deployment is the last step of either install path on Claude Platform, where MCP tunnels are a research preview. The choice between programmatic access and manual provisioning lives in `values.yaml`, so the command line does not vary with it. Once the values are edited and the manifests reviewed, run `helm install` against Anthropic's chart:

```bash
helm install mcp-tunnel \
  oci://us-docker.pkg.dev/anthropic-public-registry/charts/mcp-tunnel \
  --version 2.1.0 \
  --namespace mcp-tunnel --create-namespace \
  -f values.yaml
```